**Sonnet 5.x batch cost per million tokens? Does the point release matter?**

The point release makes no difference. Claude Sonnet 5, Claude Sonnet 5.5 and Claude Sonnet 5.6 share one set of rates in the Message Batches API: $1 / MTok for batch input and $5 / MTok for batch output. MTok means one million tokens.

The price does change if you step back a generation. Claude Sonnet 4.6 is billed at $1.50 / MTok for input and $7.50 / MTok for output in batches. As a worked case, 4 million input tokens plus 2 million output tokens cost $14 in a batch on Sonnet 5, 5.5 or 5.6, and $21 in a batch on Sonnet 4.6.